**While experimenting with Claude Managed Agents I made a throwaway custom skill, and now I'd like to clean it up. How do I get rid of it?**

Call the Delete Skill operation of the Claude Platform Skills API, `DELETE /v1/skills/{id}`. For a skill whose ID is `skill_abc123`:

```
DELETE /v1/skills/skill_abc123
```

This is the same path that retrieves a skill, with the method changed from `GET` to `DELETE`. Stop the path at the skill ID when the skill itself is the target. A path that continues to `/versions/{version}` is a different operation, Delete Version, which targets one version.